**Q: I made a `webhooks` profile in the `ant` CLI with `--scope "org:admin"`. Admin is the highest privilege, so I can use it for sending messages to Claude too, right?**

No. The `org:admin` scope grants management of a Claude Console organization, and it doesn't include calling Claude. A profile whose sign-in requested only `org:admin`, like your profile for organization webhooks, can't call Claude and can't run your usual commands. The `--admin` flag works differently: it adds `org:admin` to the scopes a sign-in already requests.

When the webhook work is done, switch back to the profile that was active before. If that was `default`, run:

```bash
ant profile activate default
```

If you exported `ANTHROPIC_AUTH_TOKEN`, unset it or close that shell as well.